A receptionist at a dental practice, Ingrid, uses Claude Sonnet 5.5 in the Claude app to reword appointment reminders. Claude pauses to reason before each reply, and she has searched the model menu for an off switch without finding one.

No switch exists for her model. In the Claude app, thinking (the step where Claude works through a problem before responding) cannot be turned off for Claude Fable 5.2, Claude Haiku 5.5, Claude Sonnet 5.5, Claude Opus 5.5, Claude Fable 5.1 or Claude Opus 5. The thinking toggle doesn't appear for models where thinking is always on. To make Claude think less on these models, choose a lower effort level. Ingrid clicks the model name next to the send button, clicks "Effort" and selects Low or Medium, both of which work well for routine tasks like hers.